Five behaviors are asked of people who take part in Anthropic's Claude for Legal project: showing empathy toward other community members, taking constructive criticism gracefully, respecting viewpoints and experiences that differ, keeping language welcoming and inclusive, and focusing on what is best for the community and the project. The list is headed "Expected behavior" in the Code of Conduct of the GitHub repository anthropics/claude-for-legal.